**`injection_location` in a vault credential response**

`injection_location` tells where in an outbound request the secret value of an `environment_variable` credential is substituted. It appears in the `auth` object that the Claude API returns for such a credential in a Managed Agents vault (beta), and it consists of two booleans. `body` says whether the placeholder, the stand-in that the secret replaces, is substituted in the request body. `header` says whether it is substituted in request header values.

```json
{
  "injection_location": { "body": true, "header": false }
}
```